A developer who pushes many small commits is asked by his manager which of his habits cost money under the team's new pull request policy.

With Claude Approvals, the GitHub check that reports who still has to approve, the answer lies in the classifiers that the policy's rules read. Naming `claude/code_review` in an `if` condition or under `advisory` means the organization can be billed for a Code Review when a pull request opens and again at each push. Even this line counts:

```yaml
    advisory: [claude/code_review]
```

For `claude/diff` and for custom classifiers, every run that calls a model is billed. A custom classifier has a `budget` key, which limits each of its runs. Charges go to the organization's usage credits, in observe mode as well as under enforcement.